The top-level `system` field of the Claude Messages API holds instructions meant for the entire conversation, and it remains usable in requests that also contain mid-conversation system messages (entries in `messages` with `role: "system"`). The two divide the work. The field carries what applies throughout. The messages are reserved for instructions that matter only later, or that must be added without invalidating the prefix stored by prompt caching. Claude Opus 5.6 is one model that supports these messages.